# Writing user-facing messages for Claude API failures in a chat app

People using a chat app should not see a raw status code when a call to the Claude API fails. What the app shows them depends on whether trying again can work, and the HTTP status with its error type answers most of that question.

| Response | What happened | Suggested text | "Try again" button |
| --- | --- | --- | --- |
| 529 `overloaded_error` | The API is temporarily overloaded | "The assistant is busy. Please try again." | Show |
| 500 `api_error` | A service issue at Anthropic | "Something went wrong with the assistant service." | Show |
| 429 `rate_limit_error`, too many requests | The app sent too many requests | "Too many messages right now." | Show |
| 429 `rate_limit_error`, monthly spend cap | The cap was reached | "The assistant is unavailable." | Hide |
| 413 `request_too_large` | The request is over the size limits | "That was too large to send." | Hide |
| 402, 403, 404 | See below | "The assistant is unavailable." | Hide |

The two 429 rows carry the same status and error type but get opposite treatment. A 429 caused by request volume is retryable. A 429 caused by a monthly spend cap is not, so a retry button there would mislead the user.

The last row groups problems that belong to the app's operators. A 402 `billing_error` means a billing or payment problem. A 403 `permission_error` means the credential in use is not allowed to perform the operation. A 404 `not_found_error` comes from an unknown endpoint, or from a model that was not found or is not available to the organization. None of the three is retryable, so the app should alert the team and keep the on-screen message short.